**Glossary: six terms for Claude Platform cost work**

**Advisor and orchestrator.** These are the two multimodel patterns, meaning architectures that add a second Claude model, that Anthropic measured for balancing cost and intelligence. One orchestrator measurement put Claude Opus 5.5 in charge of Claude Haiku 5.5 subagents. The Anthropic webinar "Building on the Claude Platform" gives a walkthrough of both patterns.

**Effort.** A level that the developer chooses for each request. Turning it down buys quicker responses and a smaller bill from the model already in use, and the payment is some intelligence.

**Free win.** A lever that reduces spend and leaves quality as it was. The group consists of prompt caching, token hygiene, a prompt audit against the model being run, and batch processing, which is 50% off for work that can wait up to 24 hours.

**Prompt caching.** Caching of context that repeats across requests. Anthropic's guide to optimizing for cost and intelligence ranks it first in size among the free wins, and in Anthropic's measurements it was usually the largest lever. Cache reads are priced differently from one model to another.

**Session budget.** A hard dollar cap placed on one Claude Managed Agents session, used when that session must not spend beyond a set sum. The amount is expressed in cents, so "500" means $5.

**Tradeoff.** A lever that exchanges cost for intelligence. Effort belongs here and prompt caching does not: lowering effort gives up intelligence to gain latency and cost, while caching costs no quality. Model choice, output caps, session budgets, an elapsed-time clock and multimodel architectures are the other tradeoffs.